**Step 10 of `custom-connector`: test against real data**

Step 10 of the `custom-connector` skill, in Anthropic's Claude for Manufacturing plugin, is the connector test. Claude pulls actual records, displays them to the customer, and asks whether anything expected is missing. The skill singles out that closing question as the thing that catches a field that quietly wasn't mapped. It also holds that vendor example payloads prove nothing, because customized fields are the norm in manufacturing.